**Event queueing in Claude Code channels**

Channel events are the notifications that a channel, an MCP server in Claude Code's research preview channels feature, pushes into a session. They join a queue in that session and are processed in order. Several notifications may come in while Claude is busy. In that case Claude Code delivers them together on the next turn, where Claude deals with them as a group.